A head of sales operations is comparing data providers, and his first question is how many people and businesses each one covers. His second is whether his reps would have to learn a new query language to use it.

For Crustdata, a plugin in the Claude marketplace, the listing gives the figures. It says the plugin offers people search and company search over 1B+ profiles and 60M+ companies. Those numbers are the listing's own claim. Alongside the two kinds of search, it lists job postings, contact enrichment and job-change data. On the second question, the listing says all of this is used by asking Claude, so a rep would put the request to Claude and have the Crustdata plugin supply the data.